**`credential_auth_required`**

`credential_auth_required` is a Claude API beta error code with HTTP status 400. It concerns an update to a credential that leaves the secret out while doing one of two things: letting the credential match a request that it did not match before, or changing a setting in `auth`. Its `details` object is `BetaCredentialAuthRequiredErrorDetails`:

```
error_code: "credential_auth_required"
details: BetaCredentialAuthRequiredErrorDetails
  error_code: "credential_auth_required"
```